**Guarding a browsing agent at more than one level**

Keeping adversarial page content from hijacking Claude takes several measures rather than one. Resistance is trained into the model, classifiers watch incoming content in real time, and red teaming tests both, through Anthropic's own security researchers and through outside adversarial evaluations. These three layers form Anthropic's prompt injection defense strategy for computer and browser use. According to its May 13, 2026 best-practices article, investment in every layer had continued since the first computer use research preview, and successive model generations were getting stronger trained-in defenses and better classifiers.